**We have promotional credits sitting in our Claude Platform organization. Can I count on them to cover what a linked product bills us?**

Not necessarily. Anthropic states that some promotional credits can't pay for requests billed to a customer through linked billing. That feature, in beta as of the November 17, 2026 announcement, lets a product built on the Claude API charge a customer's usage to the customer's own Claude Platform organization once the customer approves the link. The limitation applies to some promotional credits, so having a promotional balance doesn't by itself mean that it will pay for these customer-billed requests.